Forty minutes remain on an infrastructure engineer's AWS session, the laptop's command-line tools haven't been updated in a long while, and the task is to apply from the terminal so that a retail-pricing tool's merchant requests on Amazon Bedrock aren't retained.

Requesting access to zero data retention (ZDR) for end customers with the AWS CLI has prerequisites, and this setup needs attention first:

- **Version:** AWS CLI 2.42.0 or later.
- **Role:** a role in the account that can run the setup commands and has the `sts:GetWebIdentityToken` and `sts:TagGetWebIdentityToken` permissions.
- **Session:** at least one hour left, which means using a role that allows sessions longer than an hour.

Forty minutes is too little. The engineer confirms the CLI version, switches to a role with both permissions and a longer session, and makes the request when the admin who accepts the terms is ready.